**Sign out everywhere and reads under single sign-on (Claude Enterprise)**

Signing a member out everywhere, a beta Admin API operation sent as `POST /v1/organizations/users/{user_id}/sign_out`, works whichever single sign-on mode a Claude Enterprise organization uses. Admin API reads are equally unaffected by the mode. This sets both apart from invite creation, role updates, and member removals, which return 400 when the identity provider controls that part of user management.